**One prompt in Claude Code seems to fire off a dozen log events. How do I find everything that came from a single thing the user asked?**

Filter on `prompt.id`. A single prompt can lead Claude Code to make multiple API calls and run several tools, and this attribute on its OpenTelemetry events ties them back together. It's a UUID v4 that links all events produced while processing a user prompt.

Pick one `prompt.id` value and query for it. You get the `user_prompt` events, any `api_request` events and any `tool_result` events that occurred while that prompt was processed. Expect that more than one `user_prompt` event can share the value, because a prompt taken from the queue mid-turn carries the running turn's `prompt.id`.